**Comparison: three waiting limits in Claude Code 2.1.336**

Claude Code sometimes waits on a website, a shell command or a usage limit. Version 2.1.336 touched all three kinds of waiting, and each has its own environment variable.

| Variable | What is waiting | What the variable does | Scope |
|---|---|---|---|
| `CLAUDE_CODE_WEBFETCH_SILENCE_MS` | WebFetch, when a site sends no data | Changes the limit; 0 turns it off | The WebFetch tool |
| `BASH_DEFAULT_BACKGROUND_TIMEOUT_MS` | A background shell command | Lengthens the default time limit | Agent SDK and cloud sessions |
| `CLAUDE_CODE_RETRY_WATCHDOG_MAX_SUBAGENT_MODEL_LIMIT_WAIT_MS` | A subagent at a usage limit | Lets the wait end instead of sleeping until the limit resets | Unattended retry mode, at some usage limits |

The WebFetch variable accompanies a change in behavior. WebFetch, the tool that retrieves content from a site, now gives up after 30 seconds with no data. Before this version it waited a minute or more. A user who wants no silence limit can start Claude Code this way:

```bash
CLAUDE_CODE_WEBFETCH_SILENCE_MS=0 claude
```

The Bash variable points the other way, since its purpose is to give commands more time. It concerns only commands that run in the background, and it leaves foreground timeouts alone.

The retry variable cuts a wait short. It works in unattended retry mode, and it covers some usage limits rather than all of them.